**`slack.workspace_id` values that start with `E`**

The `slack.workspace_id` field on a Compliance API remote session, returned by `GET /v1/compliance/apps/sessions/remote` for Claude Tag sessions, identifies either a Slack workspace (for example `T0123ABCD`) or a Slack Enterprise Grid (for example `E0123ABCD`). The first letter does not settle which one it is. Some older Slack workspace identifiers also begin with `E`, so an `E` prefix is consistent with a Grid and equally consistent with an older individual workspace.